`Not executed: an earlier computer action in this turn failed.` is the halt text for Claude's computer use toolset, `computer_toolset_20260801`. An application returns it verbatim for each action skipped after a failure in a batch of `tool_use` blocks, along with `"toolset_name": "computer"` and `"is_error": true`. The browser use tool has a separate halt text of its own.

```json
{
  "type": "tool_result",
  "tool_use_id": "toolu_01Xf5W1sD8Q9aBcJ7kLmN2pQ",
  "toolset_name": "computer",
  "is_error": true,
  "content": "Not executed: an earlier computer action in this turn failed."
}
```